# Worked example: a Claude Code background session collides with an npm install

Priya has an npm installation of Claude Code on a Mac. She begins an update in one terminal:

```bash
npm install -g @anthropic-ai/claude-code
```

In a second terminal she starts a background session with `claude --bg`. It fails with `Couldn't reach the background service`, and the parentheses say `background service exited before it became reachable`, give an exit code, and quote `Error: claude native binary not installed.`

**Reading the message.** The background service is the process that hosts background sessions. Claude Code launched it, but it quit before accepting connections, which is why the session never opened. The quoted text is the first line the service printed, and it identifies what stopped it.

**Interpreting the quoted line.** This line has a known cause. An npm install was replacing the Claude Code binary at that moment, so the service ran npm's placeholder instead of the real binary.

**Recovering.** Priya lets the install finish and runs `claude --bg` again. She doesn't have to launch the service herself, since a new attempt starts it again. Running `claude daemon status` tells her whether a service is running now.

**If the line had come back.** The same quoted error with no install in progress calls for completing the npm install before trying again.

**An older trigger.** A manual install wasn't the only route to this error. Before v2.1.257, a macOS npm self-update produced the same `Error: claude native binary not installed.` failure on every start during the install window.